A payroll tool's maintainers would like their coding agent to be able to stop and check with the application before going ahead with a tool call. They had started sketching a custom approval queue to get this.

Claude Managed Agents covers the need with a permission policy named `auto`, available in Go SDK 1.72.0 and later. Under `auto`, a tool call can pause and wait for approval. The reply comes from the application's own event loop, the code that streams the session's events, so that loop must be ready to answer a pause.

```go
PermissionPolicy: anthropic.BetaManagedAgentsAgentToolsetDefaultConfigParamsPermissionPolicyUnion{
    OfAuto: &anthropic.BetaManagedAgentsAutoPolicyParam{},
},
```

When a maintainer is following the run, the loop can carry that person's decision. When the run is unattended, the loop should answer `deny`. It should never answer `allow` to every paused call.